Mei rewrote her team's incident write-up instructions on a branch called `new-postmortem` and wants to try them with an agent before merging. She doesn't need a second agent for the trial. In Claude Managed Agents (beta `managed-agents-2026-04-01`), repository skill discovery follows the checked-out ref of the session's `github_repository` resource. The agent gets the skills found in the root `.claude/skills/` directory of that branch, so a branch with different skills yields different skills.

When creating the session with the Python SDK, Mei sets this field on the resource:

```python
"checkout": {"type": "branch", "name": "new-postmortem"},
```

A session checked out at `main` still receives the skills on `main`. The same rule explains a skill that seems to be missing: it may live on a branch that wasn't checked out. Discovery runs at session start and only on Anthropic-hosted `anthropic_cloud` environments.